Sending a message from Python to `anthropic.claude-opus-5-5` on Amazon Bedrock's `bedrock-mantle` endpoint (Claude in Amazon Bedrock) takes three steps. Build a client for a region such as `us-east-1`, create a message with a model, `max_tokens`, and `messages`, then pick out the first text block of the response. The class that does the work is `AnthropicBedrockMantle`, from the `anthropic` package.

```python
from anthropic import AnthropicBedrockMantle

client = AnthropicBedrockMantle(aws_region="us-east-1")
reply = client.messages.create(
    model="anthropic.claude-opus-5-5",
    max_tokens=1024,
    messages=[{"role": "user", "content": "Suggest a name for a bakery."}],
)
for block in reply.content:
    if block.type == "text":
        print(block.text)
        break
```